**`:focus-visible` styling on Claude buttons**

`:focus-visible` is the state in which a sign-in or Linked billing button for Claude Platform OAuth (beta) displays its focus indicator:

```css
.claude-button:focus-visible {
  outline: 2px solid var(--claude-button-text);
  outline-offset: 2px;
  box-shadow: 0 0 0 2px var(--claude-button-fill);
}
```

The outline is 2 pixels wide, takes the text color, and stands 2 pixels away from the button. `box-shadow` adds a 2-pixel ring in the fill color around the button. The focus outline keeps its size when the button's font size changes.